`include_directories` needs two project paths when CMake builds against the Zoom Video SDK for Linux: `include` and `include/zoom_video_sdk`. The Zoom plugin's `video-sdk/linux` skill marks this as critical, since the SDK's headers are nested and the second path serves relative includes for `helpers/`. Its template also adds the GLib include directories:

```cmake
# CRITICAL: Include both paths for nested SDK headers
include_directories(
    ${CMAKE_SOURCE_DIR}/include
    ${CMAKE_SOURCE_DIR}/include/zoom_video_sdk  # For helpers/ relative includes
    ${GLIB_INCLUDE_DIRS}
)
```